# Troubleshooting guide for Claude Code 2.1.333

Each entry pairs a symptom with what Claude Code version 2.1.333 does about it.

**macOS refuses to start the sandbox.** If the failure reads `sandbox_apply: Operation not permitted`, the error now names the likely cause, which is another sandbox. It presents this as likely, not certain.

**Amazon Bedrock says "model identifier is invalid".** When Claude Code can't confirm a region prefix such as `eu.`, the error now says that and explains how to fix it. Read the full message for the fix.

**Bash commands are slow in a very large git repository.** The release improved how long Bash commands wait for the Bash edit diff in such repositories. After 8 failed tries with no quick success, Claude Code stops attempting the diff there for the rest of the session.

**The API rejects images as too large.** Where the API refuses images for their size and lists them, recovery now removes only the images on that list. They stay out on later turns as well.

**Background programs stop after a session on the self-hosted runner.** Check whether a `SessionEnd` hook started them. On some Linux hosts, a `SessionEnd` hook that goes past its time limit now also ends the background programs it launched. Anthropic's changelog advises making the hook finish in time or using the post-session hook.